With nothing carried over from an earlier request, a budget for Claude's agentic loop needs just a unit and an amount. The unit is fixed as `"tokens"` in the `type` field. The amount goes in `total` and covers output, thinking, tool calls and tool results over the whole loop. A leftover figure from a prior request can be supplied in `remaining`, which otherwise defaults to `total`. Together these fields make up the `task_budget` object under `output_config`, part of the Claude API's task budgets beta (`task-budgets-2026-03-13`).

```python
output_config={"task_budget": {"type": "tokens", "total": 100000}}
```